A design that breaks a hard requirement has not earned a poor score; it is out of the running. Confusing disqualification with low scoring is a common error in trade studies, according to the `trade-study-report` skill of Claude for Manufacturing. Step 5 of that skill therefore handles constraint compliance apart from scoring, never lets a disqualified option into the ranking, and lists it separately beside the requirement it violated.